The Mac Disk Cleaner plugin for Claude, which frees up disk space on a Mac, is made up of two components. Its Claude marketplace listing names them under the heading "What's included": the first is `disk-explorer` and the second is `mac-cleanup`. Both names are written in lowercase, with a hyphen joining the two words.